**`search_result` blocks inside a tool result**

A tool result, in the Claude API, is what the developer sends back after Claude calls a tool, and it can contain `search_result` blocks. These blocks carry text that the developer's code retrieved, so a lookup tool can hand over its findings in citable form. The cited text is returned in the citations of the response's text blocks; the Anthropic Go SDK exposes it as `Citations` on each `TextBlock`. A user message is the other place that accepts the same kind of block.